**Agents that an agent defines itself and that are not saved**

At the point of spawning a session thread, or within a workflow run's plan, an agent in the beta Claude Managed Agents API can define another agent itself. Such an agent is not saved, and the API calls it an inline agent. The ability is either enabled or disabled through `BetaManagedAgentsMultiagentInlineAgents`, whose parameter form is `BetaManagedAgentsMultiagentInlineAgentsParams`.

```
BetaManagedAgentsMultiagentInlineAgentsParams =
  BetaManagedAgentsMultiagentInlineAgentsEnabledParams
  or BetaManagedAgentsMultiagentInlineAgentsDisabledParams
```